An estimator keeps getting bids back late, sent to the wrong person, or laid out so differently that they can't be lined up. He wonders what a bid invitation ought to say so suppliers have what they need.

The `supplier-quote-request` skill in Claude for Manufacturing specifies what every supplier email draft carries at step 9:

- the addressee
- a subject with the event reference
- the package title and drawing revision
- the response due date
- who to send the bid to
- the technical contact
- a line saying the bid must follow the mandated format in the package

The package is the request-for-quote document that the buyer attaches. With these items, each supplier is told the deadline, the recipient, whom to ask technical questions, which drawing revision to quote, and the format its bid must use.